**Finding out which app was added to a computer use list**

The Compliance API activity feed cannot tell you which app an organization added to or removed from its computer use app lists. It reports a count and omits both the app IDs and the difference between the old and new lists. The count is of app IDs, not apps, because a single app may have several IDs, and it may be identical before and after an edit. This holds for the denied list update, `claude_computer_use_denied_apps_changed`, and for the allowed list update, `claude_computer_use_allowed_apps_changed`.